**Reacting to action template edits in the email-agent demo**

Code that needs the current list of action templates whenever a `.ts` file in `agent/custom_scripts/actions` changes can supply a callback in the email-agent demo (anthropics/claude-agent-sdk-demos, Actions Specification v2). Each file event for a `.ts` name, whatever its type, triggers a full reload with `loadAllTemplates()`, and the callback receives the fresh `ActionTemplate[]`. The watching relies on the `watch` function from `fs/promises`. The TypeScript method that takes the callback is `ActionsManager.watchTemplates()`:

```typescript
async watchTemplates(onChange: (templates: ActionTemplate[]) => void)
```